Persisting a position too early is the mistake to avoid when copying an organization's older activities out of Anthropic's Compliance API. The final `last_id` should be saved only once all pages it covers are in storage. Before that, the client starts at its saved cursor, or sends no `after_id` to start from the beginning, and keeps requesting with `after_id=<last_id>` until `has_more` comes back `false`. This procedure is the Activity Feed's production backfill loop.